An egress proxy URL can include a password, which shapes how you prepare `claude self-hosted-agent-proxy doctor` on a VM where Claude Code's self-hosted Agent Proxy sits behind a corporate egress proxy. If the systemd unit defines `HTTPS_PROXY` or `NO_PROXY`, `doctor` needs matching values. Enter them from your own terminal, never as part of a command line, and store them in a file no account but the proxy's can read. Their place is the `env` key of the proxy account's `~/.claude/settings.json`, which `doctor` reads.